**Questions and answers: trading cost for intelligence on Claude Platform**

**Which controls can affect quality, and which can't?**
Model choice, effort, output caps and session budgets, an elapsed-time clock, and multimodel architectures are tradeoffs: they exchange cost for intelligence. Prompt caching, token hygiene, batch processing and a prompt audit against your current model are free wins that lower spend at the same quality. A workspace spend limit backs up both groups.

**Is there a way to use lower effort without a lower pass rate?**
Yes, when tests or a verifier can judge the output. Send everything at `low` effort, then repeat whatever failed at `high`. In Anthropic's tests the pass rate matched an all-`high` run and the cost was about 40% lower.

**What is the elapsed-time clock?**
You tell the model that time matters and show it how long the run has taken so far. Agent runs in Anthropic's tests finished in 7% to 47% less time and gave up a few points of score.

**When does an advisor make sense?**
An advisor is a second model that a lower-cost model can consult. It fits when the lower-cost model gets stuck only on hard decisions. An advisor that is never consulted can't help, so measure the consult rate, and first price the advisor's model by itself at low effort.

**When does an orchestrator make sense?**
Use it when a job won't fit in a single context window. The work is split up and the parts go to lower-cost models. Both multimodel levers are narrower than prompt caching, which was usually the largest lever Anthropic measured.